Threat hunting enrichment through CQL `match()` queries relies on lookup files in Falcon Next-Gen SIEM. Those lookup files are among several adjacent concerns that Claude can handle while building Falcon Fusion workflows, alongside event queries that are schemaless and use CQL/FQL, and patterns for loops and conditionals. Support for all three comes from the CrowdStrike Falcon Fusion plugin in the Claude marketplace.